**Remove and retry, or relocate**

A HIPAA-enabled organization whose Claude API request includes a feature ineligible under HIPAA readiness has two ways forward. It can drop the feature and send the request again. If the workload needs the feature and doesn't require HIPAA readiness, it can run in a separate organization. The features to act on are listed in a `400` `invalid_request_error` like this one, which isn't a reliable way to catch every uncovered feature:

```json
{
  "type": "error",
  "error": {
    "type": "invalid_request_error",
    "message": "The requested features are not available for HIPAA-configured organizations: code_execution."
  }
}
```